An infrastructure manager at a brokerage has a spreadsheet of personal gateway tokens to load for Claude Office add-in users. She is working with Claude through the `claude-for-msft-365-install` plugin and asks how the tokens get applied without being pasted into the conversation.

The plugin's `update-user-attrs` command describes its bulk CSV path as one where values never enter the chat, and it tells Claude how to keep it that way. She prepares `users.csv` herself, with UPNs in the first column and attribute keys as the other headers. Claude is instructed to write the apply script next to that CSV: `apply.sh` on macOS or Linux, `apply.ps1` on Windows. She reviews the script and runs it. The command tells Claude not to `cat` either file, so it sees only the success and failure marks, and to report the ✓ and ✗ counts.